A per-session override in Claude Managed Agents lets a single session use an `inference_geo` value other than the one pinned in its agent's model configuration. `inference_geo` controls where model inference runs and takes `"us"` (US-based infrastructure only) or `"global"` (any available geography). The developer supplies the override at session creation. It belongs to data residency, which Managed Agents supports on select models through the Claude API and Claude Platform on AWS.